A group's permission policy in the Enterprise Admin Console can carry a server list, and an MCP server left off that list is withheld from the group in both Claude Desktop and the Claude for Microsoft 365 add-in. Membership in several groups creates an exception. A member who also belongs to a group whose policy selects the server keeps it, unless a tool rule removes it from the add-in. A tool rule is a setting on a server's tool, such as "allow" or "blocked", and the add-in drops any server that has one.